The `description` field of a subagent definition in the Claude Agent SDK drives automatic invocation. Claude compares the task with each subagent's `description` and decides by itself when to delegate to one of these separate agent instances. A `performance-optimizer` subagent described as "Performance optimization specialist for query tuning", for example, fits a prompt about optimizing queries. Clear, specific wording lets Claude match each task to the right subagent.